`thinking.display` has one effect in the Claude Messages API: it sets the text that thinking blocks hold. What Claude generates stays the same under every value, and so do the billed amount and the signature. One request can use `"summarized"` and the next `"omitted"`, since the value may change between requests. The field doesn't force a block to exist, so a response in which Claude skipped thinking has no thinking block for any value.

```json
{"type": "adaptive", "display": "summarized"}
```